**Q: My agent hands in first drafts and calls it done. Does Claude Managed Agents have anything built in that makes it revise until the work meets my standards?**

Outcomes do this. In Claude Managed Agents (beta), an outcome sets up a rubric-graded iterate loop: the agent's work is assessed against a rubric, meaning your written criteria, and the agent iterates on it.

You start the loop by sending the `user.define_outcome` event to the session. A grader carries out the evaluation, so your client does not need its own scoring step. The grading is visible among the session's events under the `span.outcome_evaluation_*` names. Outcomes are enabled by the `managed-agents-2026-04-01` beta header, which the SDK sets for you on `client.beta.sessions.*` calls.